Someone who needs a Postgres, MySQL or MongoDB database on Railway, a Redis instance, or an S3-compatible storage bucket can set it up from Claude Code. The same holds for custom domains, private networking and deployments across multiple regions. Each of these is on the list of features supported by the Railway plugin in the Claude plugin marketplace.